**Questions and answers: gaps, failures and limits in Claude for Manufacturing**

These answers describe four skills in Anthropic's Claude for Manufacturing plugin, as its README presents them.

*What happens to records that do not join?*
`data-consolidate` joins the export folder and any connected systems on part number, production work order, sales order, lot, asset and supplier. Alongside its single workbook, it returns a report naming each unmatched record and what to do about it. No connector is required, as scheduled exports are the designed path.

*Can a parameter sweep produce thousands of CAD variants unannounced?*
`design-space-explore` displays the variant count and waits for a yes before it runs a single one. The reason given is that "a live CAD connection makes 3,000 variants as easily as 30."

*Are failed variants dropped?*
They are kept. Variants that failed to regenerate come out with the rest, in the shape `trade-study-report` will read.

*Does a trade study fill in blank cells?*
It does not. `trade-study-report` builds a ranked, cited comparison of design options from the filled-in matrix and any existing analysis, and it invents no score for an empty cell.

*How is an option that misses a hard requirement treated?*
The option is disqualified outright. It is not merely given a lower mark.

*Does connecting an unsupported system mean building something?*
Usually not. `custom-connector` checks first for an MCP the vendor already ships, which most of the time exists and only needs an admin to turn it on.

*What comes with a new connection?*
The data is mapped onto the dataset all the other skills read, credentials stay out of the conversation, and the user is told before handover how the connection will eventually break.